After his firm switched Claude Desktop from a cloud provider to Claude Enterprise, architect Rafael opened a project and found no folder of drawings attached. He feared the move had wiped them.

The files are still where they were on his computer. Tasks and projects normally migrate with their folders, but a few system or network folders don't come along, and neither do folders left out by `allowedWorkspaceFolders`, a setting in IT's policy or profile.

When a migrated session or project is missing its folder, Rafael attaches the folder again. If Claude refuses that folder, he asks his IT team which folders are allowed and moves the files into one of them. The same steps apply to a session as to a project.